**Installing one folder of another repository as a plugin**

A Claude Code plugin may live in a folder like `tools/formatter` inside a repository other than the marketplace's own. The marketplace entry gives that folder in `path` and the repository in `url`, written as a complete git address or in GitHub's short `owner/repo` form. Nothing outside the folder is installed. The plugin source type is `git-subdir`:

```json
"source": { "source": "git-subdir", "url": "https://github.com/your-org/monorepo.git", "path": "tools/formatter" }
```